At month's end, the developer of a wedding-seating planner searches the inbox for a separate invoice covering Claude, which the app calls through its Google Cloud project to suggest table arrangements. The place to look is the Google Cloud bill, because charges for both Claude offerings on Google Cloud appear there.

The route onto that bill differs by offering. Claude Models on Google Cloud (Anthropic managed), in which Anthropic operates the Claude API, is billed through Google Cloud Marketplace. Claude Models on Google Cloud (Google managed), in which Google operates Claude models as part of Agent Platform, is billed by Google Cloud as Agent Platform usage.

The SDK client in the planner's code shows which case applies. A client name containing `GoogleCloud` means Marketplace billing, and a name containing `Vertex` means Agent Platform usage. In Go, both names are all lowercase.